Marcus, a brand protection manager, has just answered the opening setup questions about his role and which outside tools are hooked up. He wants to know where those answers land and whether his role affects the documents he will get.

At the end of Part 0 of its cold-start interview, the ip-legal plugin in Anthropic's claude-for-legal repository records them in the plugin config. The cold-start-interview skill tells Claude to write two sections immediately after `## Company profile`:

```
## Company profile
## Who's using this
## Available integrations
```

The skill also has Claude update the `## Outputs` section so that the work-product header is conditional on the user's role, following the practice profile template. The header on the plugin's work product therefore depends on the role Marcus gave. If he connects a tool later, `/ip-legal:cold-start-interview --check-integrations` refreshes `## Available integrations`.